**How an MCP server fingerprints each file of a skill**

To let a host check that a downloaded skill file matches what was advertised, an MCP server hashes the file's raw bytes with SHA-256 and publishes the result beside the file's `uri` in the skill's `resources` array. The published string begins with `sha256:` and ends with exactly 64 hexadecimal characters in lowercase, giving the form `sha256:{hex}`. This value is the `digest` field defined by SEP-2640, the Skills Extension proposal for the Model Context Protocol, which was created on 2026-04-23 and has Final status.